**What Claude Code's word shortcuts count as a word**

`Alt+B`, `Alt+F`, `Alt+D`, `Option+Delete` and `Ctrl+Backspace` are the word shortcuts of the Claude Code prompt. They treat a word as a run of letters and digits, so punctuation such as `_`, `.` and `/` separates words. With `src/utils/foo.ts` in the prompt, repeated presses of `Alt+B` stop at the start of `ts`, `foo`, `utils` and `src`. In text written without spaces, such as Chinese or Japanese, the shortcuts still move or delete one word at a time. These conventions apply in Claude Code v2.1.261 and later.